**Organization sync connections by Git host**

Organization sync on claude.ai reads a plugin marketplace repository through a connection that depends on the host:

* **github.com**: the Claude GitHub App, installed while setting up the sync
* **A GitHub Enterprise Server host**: the organization's GitHub Enterprise App
* **gitlab.com or a self-managed GitLab instance**: the access token stored in the organization's GitLab configuration for that host

In each case the connection belongs to the organization, and members' own Git credentials are not used.